**Q: I want to see what each Claude API request is actually billed on. Do I have to count the tokens myself?**

No, the API returns the counts with the response. In Python, the object returned by `client.messages.create` has a `usage` field that reports the input and output tokens, and those are what your bill is calculated on. This example uses Claude Haiku 4.5, with `client` as your API client and `prompt` as your text:

```python
response = client.messages.create(
    model="claude-haiku-4-5",
    max_tokens=300,
    messages=[{"role": "user", "content": prompt}],
)
print(response.usage)
```

Printing `response.usage` is also handy when comparing models. Run one prompt through Claude Haiku 4.5, Claude Sonnet 5 and Claude Opus 5, and you can see each model's token counts next to each other.